An investor relations lead has to send the fund's investors a polished update on two companies. One company's numbers are in Chronograph, while the other's exist as an Excel model a colleague sent over.

The `chronograph-portfolio-company-one-pager` component of the Chronograph GP plugin for Claude handles both cases. It generates one-pagers, investor reports and LP quarterly updates (LPs are the limited partners who invest in a fund) for private equity portfolio companies. Its output is fully styled, self-contained HTML. It accepts data from either of two places: fetched live through the Chronograph MCP, the Model Context Protocol connection to Chronograph, or read from an uploaded Excel model. For the first company she uses the live Chronograph data, and for the second she uploads the spreadsheet. The component also handles metric formatting.